Mei runs the back end for an online language school and has her token service up. Her colleague on the student-facing site asks exactly what the browser should send to get a credential for a screen-assisted help session.

The Cobrowse get-started guide in the partner-built Zoom plugin for Claude gives the customer request: a JSON POST to the developer's token service, whose reply carries a JSON Web Token (JWT) in `token`.

```javascript
const response = await fetch('https://YOUR_TOKEN_SERVICE_BASE_URL', {
  method: 'POST',
  headers: { 'Content-Type': 'application/json' },
  body: JSON.stringify({
    role: 1,
    userId: 'customer_' + Date.now(),
    userName: 'Customer'
  })
});
const { token } = await response.json();
```

The value `role: 1` marks the requester as a customer in the Zoom Cobrowse SDK, since role 2 is the agent. The example builds `userId` from `'customer_' + Date.now()`, and the URL is a placeholder for Mei's service address.